Workspaces can drop off an OpenTelemetry destination's list on Claude Platform on AWS with nothing about it in the Terraform plan. The workspaces at risk are those outside the user's own account and Region, which Terraform cannot see. Two kinds of apply can remove them: one that replaces the destination, and one that changes coverage from one of `all`, `include` and `exclude` to another. The warning applies to the `workspaces` argument of the `anthropic_beta_telemetry_destination` resource in the Anthropic Terraform provider.